**How the canva-creator example's calendar assigns formats and angles**

The posting calendar in the canva-creator skill's worked example, from Anthropic's small-business plugin, pairs each channel with an asset type. Instagram feed entries are square posts, Facebook feed entries are landscape posts, and Instagram story entries use story assets. The caption angle, meaning the approach a post's text takes, changes from row to row: product intro, social proof, offer urgency, education, brand story and lifestyle all appear in the first six entries.